A finance lecturer needs a worked example showing students how to weigh a staffing plan against its alternatives. The sample report `hiring_decision.md`, from the Claude Agent SDK chief of staff agent example in anthropics/claude-cookbooks, does this for the made-up company TechStart Inc using sample figures. Against hiring three US senior engineers at once, it scores four alternatives out of 10: staggered hiring (9/10), contractors (6/10), a mix of 2 senior and 2 junior engineers (7/10), and an offshore/nearshore team (7/10). A cost-benefit summary table then lines the options up by monthly cost, 12-month total, runway impact, velocity and risk. In that table, offshore costs $35K monthly and $505K over 12 months, with -4.2 months of runway, 80% velocity and High risk. Contractors cost $72K monthly and $864K over 12 months, with -10.8 months, 90% velocity and Medium risk.